One sentence can tell Claude what a persona is called, which company it serves and what kind of assistant it is. A system prompt written on that plan begins by naming the bot, describes it as "the enterprise-grade AI assistant", ties it to AcmeTechCo, and then moves on to bullets under "Your role:". This is how Anthropic's role prompting example for an enterprise chatbot introduces its character, AcmeBot.